`tool_name` on a Claude for M365 diagnostic log record identifies the tool the record is about, when there is one. An MCP connector tool appears as `mcp__<server>__<tool>`, whereas spans record it as the literal `mcp_tool`. One case is reduced: a custom OpenTelemetry collector delivered by an administrator-managed settings document that does not select tool inputs, the `toolDetails` category. For that collector the add-in replaces the server and tool parts with hashes, so one tool always has the same value, and adds a `body.length` attribute holding the length of the message.